**Q: What are the steps, and who has to do them, to let a Claude Tag channel work on one of our github.com repositories? Our sessions run in a Claude Code self-hosted environment.**

Three setup steps give the channel access:

1. Install the Claude GitHub App on the GitHub organization or account that owns the repository, and include the repository in the installation.
2. Have an Owner of your Claude organization who also owns the GitHub organization link it to your Claude organization.
3. Have an Owner, or someone with the Claude Tag Admin permission, grant the repository to the channel.

Then start a new thread in the channel and name the repository in your first message. The runner's git credentials don't provide this access. Self-hosted environments are in public beta on Team and Enterprise plans.